**Quick check: in Anthropic's financial services guide to building autonomous AI agents, "Claude" means a family of models and not a single one, right?**

Right. The guide introduces Claude as "Anthropic's family of state-of-the-art foundational models designed for safety and reliability." The name therefore covers a group of foundational models, and the two design aims that Anthropic attaches to them in that description are safety and reliability. The phrase "state-of-the-art" is Anthropic's own characterization of its models. In the guide, Claude is what financial institutions use to build secure, scalable AI agents, and those agents are deployed through Amazon Bedrock's fully managed generative AI infrastructure.